Filing permits on utility and municipality websites run by third parties, handling permit emails as they arrive, and working inside a custom customer relationship management (CRM) system to schedule, complete tasks, analyze files and hand work to people all run through one unified system at Freedom Forever. According to Anthropic's case study, the solar installer's primary agent framework for these production workflows is Claude Agent SDK.